**Q: If I export my Claude data, will I get back all the PDFs and spreadsheets I uploaded? I assumed it was a full backup of everything.**

No, the original files you uploaded are left out, so don't treat a Claude data export as a complete backup.

What you do receive is your conversation data, the user data tied to your account, and any voice recordings you've shared with Anthropic. Your saved monthly recaps come along as well, although some exceptions apply to those.

One more gap is worth knowing about: the saved Personal Finance dashboard isn't part of exports yet. For those PDFs and spreadsheets, rely on your own copies, since the export won't return them.